**A blank line in the environment template**

The shared startup script for a radio station's playlist-blurb service lists every known setting and leaves unused ones blank:

```bash
export ANTHROPIC_AUTH_TOKEN=""
```

The service is configured for Workload Identity Federation, which obtains a Claude API token by exchanging an identity provider's JWT. Even so, authentication fails with an empty credential.

Blank and absent are different states to the Anthropic SDK. A credential environment variable that is exported with an empty string can still win its precedence slot, and the SDK then tries to authenticate with nothing. The same warning covers other credential variables, such as `ANTHROPIC_API_KEY`. The rule is to use `unset VAR` and avoid `VAR=""`, so the script's line becomes:

```bash
unset ANTHROPIC_AUTH_TOKEN
```